`claude-haiku-4-5-20251001` is the model used in Anthropic's batch content moderation example for the Claude API, where many user messages are assessed in one request. The Haiku model is chosen there for lower costs. The Python SDK call sets `max_tokens` to 2048 and sends the moderation prompt, held in `assessment_prompt`, as a single user message:

```python
response = client.messages.create(
    model="claude-haiku-4-5-20251001",
    max_tokens=2048,
    messages=[{"role": "user", "content": assessment_prompt}],
)
```